**Q: Hobbyist maker here! Everything I've seen about AI integrations is documents and spreadsheets. Could an AI model ever help me make a physical object?**

It can. One thing MCP (Model Context Protocol) can enable is AI models creating 3D designs on Blender and then printing them out using a 3D printer. MCP is an open-source standard that connects AI applications to external systems, and those systems aren't limited to documents. In this example, Blender is where the model builds the 3D design, and the 3D printer turns that design into a physical object.